# Decision guide: where and how to declare a tool for Claude

**Which product runs the conversation?**

Tool declaration on Claude Platform depends on the product.

| | Messages API | Managed Agents |
| --- | --- | --- |
| Where the tool is defined | In the request's `tools` | On the agent, with `type` `"custom"` |
| How a call is handled | Results are sent as `tool_result` blocks | Calls arrive as `agent.custom_tool_use` events |

An application that sends Messages API requests places its tool definitions in the request. An application built on Managed Agents declares its custom tools on the agent and listens for the events.

**Is the tool your own, or one with an Anthropic schema?**

A tool of your own, such as an inventory lookup, is a user-defined tool with a `name`, a `description` and an `input_schema`. The bash and text editor tools are Anthropic-schema client tools instead. A Claude API request declares them by a date-versioned `type`, and the accepted fields are specific to each tool.

**Which platform serves the model?**

Defining tools has stable status on each of these:

- Claude API
- Amazon Bedrock
- Amazon Bedrock (bedrock-runtime)
- Claude Platform on AWS
- Claude Models on Google Cloud (Anthropic managed)
- Claude Models on Google Cloud (Google managed)
- Microsoft Foundry

**Which model?**

Supported models include `claude-fable-5-2`, `claude-mythos-5-2`, `claude-opus-5-6`, `claude-sonnet-5-6`, `claude-haiku-5-5` and `claude-haiku-4-5-20251001`, among others.